`use-case-triage`, a skill in the privacy-legal plugin of Anthropic's claude-for-legal repository, decides whether a processing activity needs a privacy assessment or can go ahead. It says that "It's anonymized" does not automatically mean PROCEED, the classification that lets an activity continue. When a user makes that claim, the skill instructs Claude to ask how the data is anonymized and whether re-identification is realistically possible given the data set.